A 20x gain in the speed of creating software, available to anyone, is the headline claim of one of Anthropic's Claude Platform customer case studies. The company it concerns is Lovable, an EMEA startup that lets people describe an app in plain language and refine it through conversation. As Anthropic's title puts it, Lovable helps people build software that much faster with Claude.